**`text_stream` inside `client.messages.stream(...)`**

`client.messages.stream(...)` is the streaming call of the Anthropic Python SDK for the Claude Messages API. It is opened with a `with` statement, which binds a stream object. That object's `text_stream` iterator yields the pieces of text one after another, so a `for` loop can print each as it comes. This example uses Claude Opus 5.6:

```python
import anthropic

with anthropic.Anthropic().messages.stream(
    max_tokens=1024,
    messages=[{"role": "user", "content": "Hello"}],
    model="claude-opus-5-6",
) as stream:
    for text in stream.text_stream:
        print(text, end="", flush=True)
```